**New to WIF here. Can an `org:admin` federation rule point at my ordinary developer service account?**

No. In Claude Platform's Workload Identity Federation (WIF), a rule with `oauth_scope: org:admin` must target a service account whose `organization_role` is `admin`. The target is the service account that the rule's minted tokens act as, so an account with the `developer` role does not qualify for that scope.

Two related limits shape the setup. Setting `organization_role` to `admin` takes the Claude Console or an interactive token from your own login, because a federated token cannot do it. The `org:admin` rule itself has to be created in the Console, since OAuth callers of the Admin API are limited to rules scoped `workspace:developer` or `workspace:inference`.